Eight digits at the end of a tool name worry the maintainer of a language-tutoring app. He sees `web_search_20250305` in his code, notices newer dates exist, and fears the digits work like an expiry stamp.

On Claude Platform that `_YYYYMMDD` suffix is a version marker, and most Anthropic-provided tools carry one in their `type` string. Anthropic releases a new version when a tool's behavior, schema or model support changes. Older versions remain available so that existing integrations continue to work, which means a newer date alone doesn't force him to rewrite the tutoring app.

The thing to watch is a change of model, because supported models vary by tool and by tool version. For web search and code execution, his code can check through the Models API whether a given model accepts the tool.